**How to review a result from Claude Tag**

Reviewing is the last of four steps in handing Claude Tag (`@Claude` in a workspace channel) a whole task, after picking the work, writing the request and letting Claude work. A well-written request has already told Claude when to step in, what counts as done, and how to decide in your absence. The review confirms what came of it.

1. **Scale the effort to the stakes.** Review every result before using it, and look more closely when more depends on it. A result in a thread arrives without the dashboards or documents that you would normally compare it with.
2. **Follow the citations.** Open the links, files or queries that Claude cited to see how it reached its answer.
3. **Read the checklist if something is off.** Claude's progress checklist shows what it actually did.
4. **Probe gaps.** When the work is incomplete, ask which sources or channels were searched. Claude may have been blocked from some of them, or it may have ended the task early.
5. **Rewrite an unclear request.** Reply in the thread with what you want, the form it should take, what to prioritize and where to look.
6. **Save team patterns.** If Claude missed a pattern that your team follows, including the way you check work, save it to memory with `remember for this channel`. The correction goes into the channel's notes, so everyone in the channel benefits in later work.

An example of the last step:

```
@Claude remember for this channel: every figure in a summary needs a
link to where it came from.
```